`tunnel-client`, `mcp-proxy`, and `setup` are components of the Claude Enterprise MCP tunnel stack, and they use the network on different schedules. `tunnel-client`, the tunnel client, holds long-lived connections at runtime. `mcp-proxy`, the stack's proxy, also connects at runtime, reaching your MCP servers on the ports and protocols configured in your routes. `setup`, the setup component, contacts `api.anthropic.com` on each run with a setup token. A later certificate authority (CA) replacement counts as such a run.